A forecast in the Go Model Context Protocol (MCP) weather server is requested by coordinates. The forecast tool accepts a `latitude` parameter described as "Latitude of the location" and a `longitude` parameter described as "Longitude of the location", each held as a `float64`. The Go struct that declares this pair, with `json` tags for names and `jsonschema` tags for descriptions, is `ForecastInput`:

```go
type ForecastInput struct {
	Latitude  float64 `json:"latitude" jsonschema:"Latitude of the location"`
	Longitude float64 `json:"longitude" jsonschema:"Longitude of the location"`
}
```